Switching a Microsoft Foundry deployment from Azure hosting to Anthropic hosting unlocks some Claude features, but not all. Although Foundry supports most Claude features, and each feature page has an Availability section stating Foundry support by hosting option, certain ones are missing under both options. That group includes the Message Batches API, the Models API, the Admin API, the Compliance API, the Advisor tool and Claude Managed Agents.